Satispay's engineers used Claude Code for four kinds of work, according to Anthropic's case study: writing new code, modifying existing services, navigating unfamiliar parts of the codebase and running a Claude review pass before human review. They picked Opus or Sonnet depending on the task and had full access to the 1M-token context window. Satispay managed spend at the budget level rather than per seat, so nobody paused mid-task to justify a more capable model.